Requests from a campsite reservation bot are rejected intermittently. The logs show a pattern: it happens after turns in which Claude asked to click a date field, type a date and take a screenshot together. The loop ran only the first action and replied once.

Claude often issues several calls per turn with the browser use tool (`browser_toolset_20260801`) on the Claude API. An application that handles the calls itself must run them in order and return one `tool_result` per call in the next `user` message, each echoing `"toolset_name": "browser"`. If any call goes unanswered, the next request is rejected. For the turn above, the fix is to execute `left_click`, then `type`, then `screenshot`, and send three results together.

Browser use works on Claude Opus 4.8 and later, Sonnet 5 and later, Haiku 5.5, and Fable and Mythos models, but not in Managed Agents.